**Q: When my editor is attached to a dev container, what actually runs where? I want to know whether Claude Code will see the container's dependencies or the ones installed on my host.**

Claude Code sees the container's. In a dev container setup, an editor that supports the Dev Containers spec connects to a Docker container, and your host repository is bind-mounted into it as the workspace. You browse and edit files in the editor as usual. The integrated terminal, language servers and build tools all run inside the container, not on your host.

Claude Code runs inside the container as well, which means it works with the same files, dependencies and tools as the rest of your project's toolchain.